**I piped my credential definition into the `ant` CLI and the scope vanished, with no error at all. What's the right way to create a `wag` credential from the command line?**

Some `ant` releases silently drop `scope` when it arrives on standard input. Put the `auth` object in the `--auth` flag instead. For workload authorization grants (beta) on self-hosted Claude Managed Agents, the command is:

```bash
ant beta:vaults:credentials create \
  --vault-id vlt_011CZkZDLs7fYzm3hXhGLUvx \
  --display-name Tickets \
  --beta managed-agents-2026-04-01,self-hosted-2026-12-01 \
  --auth '{type: wag, mcp_server_url: "https://mcp.example.com/tickets", scope: "tickets:read"}'
```

Notice that `--beta` lists two names. The flag replaces the default beta and doesn't add to it, which is why `managed-agents-2026-04-01` must appear next to `self-hosted-2026-12-01`. Delete the credential that lost its scope before adding it again.